**The settings that shape an on-demand summary**

On-demand compaction, in beta under the header `compact-2026-09-04`, hands the application control over when a Claude conversation is condensed. One request with the `compaction` parameter yields a summary instead of a reply, and later turns build on it. The settings for that summarizing work come from the request itself.

The first is the model. The summarization call runs on whichever model the request names, and that model must support the feature. Eighteen do. The Opus models are `claude-opus-4-6`, `claude-opus-4-7`, `claude-opus-4-8`, `claude-opus-5`, `claude-opus-5-5` and `claude-opus-5-6`. The Sonnet models are `claude-sonnet-4-6`, `claude-sonnet-5`, `claude-sonnet-5-5` and `claude-sonnet-5-6`. Mythos contributes `claude-mythos-preview`, `claude-mythos-5`, `claude-mythos-5-1` and `claude-mythos-5-2`, and Fable contributes `claude-fable-5`, `claude-fable-5-1` and `claude-fable-5-2`. The only Haiku model is `claude-haiku-5-5`.

The system prompt, tools and thinking settings carry over in the same way. Tools are treated as reading material: the call sees their definitions and executes none of them.

Thinking interacts with `max_tokens`, which is a single ceiling for the whole call. Any thinking before the summary draws on the same allowance as the summary text, so the limit has to leave space for a long result, and a call that reaches it returns no summary. Anthropic's example uses 16000. For Claude Opus 5.6, which writes long summaries, 16,000 is the lowest value to set, rising to at least 64,000 with streaming at the `xhigh` or `max` effort level.